Tickets for a stadium concert went on sale at noon, and the vendor's seat-finder assistant on Claude Opus 5.5 began failing within minutes. Its error handler watched for only one status code. The assistant sends `speed: "fast"` to use fast mode, Claude's premium-priced faster inference configuration. A fast request that goes beyond fast mode's rate limits, its ramp limits, or its capacity returns a `429` or `529` error, so the handler needs to cover both codes.

Fast mode's rate limit is separate from the standard ones, and exceeding it produces a `429` with a `retry-after` header saying when capacity is available. Ramp limits matter for an on-sale surge: after a sharp rise in fast mode usage, a `429` can appear even while the organization is under its fast mode rate limit. On Claude Models on Google Cloud (Google managed), Google Cloud manages rate limits and quotas.